**Briefing: script safety in the plugin-dev hook tools**

*Background.* The plugin-dev toolkit in the anthropics/claude-plugins-official repository has a hook-development skill for Claude Code plugin authors. It includes `validate-hook-schema.sh`, `test-hook.sh` and `hook-linter.sh`, three scripts for validating, testing and linting hook implementations ahead of deployment.

*What the linter examines.* `hook-linter.sh` makes ten checks on a hook script:

- presence of a shebang line
- use of `set -euo pipefail`
- reading of input from stdin
- proper error handling
- variable quoting, for injection prevention
- exit code usage
- hardcoded paths
- long-running code
- error output sent to stderr
- input validation

*Guidance on injection.* The README for these scripts names injection vulnerabilities as a common issue and gives four defenses. Authors should always quote variables (`"$variable"`), use `set -euo pipefail`, validate all input fields, and run the linter. The first three each correspond to an item in the list above: quoting, `set -euo pipefail` usage and input validation.

*Working habits.* The same README recommends reading the linter's output for security and best-practice issues. It advises testing every hook before deploying it so that user workflows are not broken, and creating different test inputs for different scenarios: safe operations, dangerous operations and edge cases. When a hook's behavior needs debugging, verbose mode (`-v`) in `test-hook.sh` is the suggested aid. The configuration file, `hooks.json`, should be validated after any change to it.